**What remains after a customer is disconnected**

A developer of a gym scheduling assistant disconnected a fitness chain yesterday. The chain still appears on the User profiles page of the Claude Console, and its credentials are still in the vault. She isn't sure whether the disconnect worked or what she can remove.

Both leftovers are expected in Claude Platform OAuth Linked billing (beta). The user profile is the record that her organization created to link the chain, and unlinking leaves it in place. Its status changes to **Unlinked**, which members with the Admin role can see. If the chain returns, she links it again with this same profile.

The OAuth tokens belong to the connection, the record that tied the chain's Claude organization to the profile. They no longer work once it has ended, so she can delete them from her secret store.